**Custom skill entries in the Create Agent `skills` array**

`type: "custom"` marks an entry in `skills` as a user-created skill when you call the Claude API's Create Agent endpoint, `POST /v1/agents`. The endpoint is in beta, so requests must send `managed-agents-2026-04-01` in the `anthropic-beta` header. The entry's `skill_id` holds the custom skill's tagged ID, a string of 1 to 64 characters. An optional `version` field accepts a string or null. The ID below is abbreviated.

```json
{
  "skills": [
    {"type": "custom", "skill_id": "skill_01XJ5..."}
  ]
}
```